Two Anthropic Python SDK clients can live in one program, one producing OpenTelemetry spans and the other producing none. With a tracer provider already registered through `trace.set_tracer_provider(provider)`, the first client is constructed plainly and its Claude API calls are traced. The second is told at construction to turn spans off for itself alone.

```python
from anthropic import Anthropic

client = Anthropic()
quiet_client = Anthropic(open_telemetry=False)
```

The per-client switch is the constructor argument `open_telemetry=False`.